**Q: `DescribeStatement` in the Redshift Data API gave me a `Duration` of 3141592653. That's milliseconds, isn't it? Some of the other fields puzzle me too.**

It isn't milliseconds. `Duration` is in nanoseconds, so that value is a little over three seconds. The redshift-api skill in Anthropic's claude-tag-plugins repository explains three other fields in the Amazon Redshift Data API's `DescribeStatement` response. `ResultRows` is `-1` until the statement finishes. `HasResultSet` is `false` for DDL and DML statements such as INSERT, UPDATE and CREATE, which means there is nothing to fetch. `RedshiftQueryId` cross-references `SYS_QUERY_HISTORY` / `STL_QUERY`, which you can use for query tuning.